`claude_code` is a system prompt preset, and it is the only configuration in which Claude Code adds a delegation instruction of its own on Claude Opus 5. A delegation instruction tells the model when to pass work to subagents, which are helper agents. Two other configurations receive nothing: a custom system prompt and an omitted system prompt. In either case the developer of the Claude Code or Claude Agent SDK harness has to add the instruction, for example one that restricts delegation to large, independent, parallelizable tasks.